When a team wants to pass its brand rules to an AI agent such as Claude or ChatGPT, an approved brand voice guide can be turned into three kinds of concise, reusable material: writing context for the AI, templates and review instructions. The Brand Tone Skills - Automations.app plugin in the Claude marketplace lists a skill that performs this conversion, named brand-voice-agent-handoff.